**Control before a run and control during one**

Developers shape behavior in Claude Managed Agents (beta) at two moments. Ahead of a run, they decide on the model, system prompt, and the specific tools to enable, ideally only those the task needs. Those choices are stored as an agent, a configuration that is versioned and reusable, and a session refers to it by ID in the Python SDK:

```python
session = client.beta.sessions.create(
    agent=agent.id,
    environment_id=environment.id,
    title="Quickstart session",
)
```

While work is underway, reacting to events and steering the agent happen through the session event stream.